**Glossary: keys, IDs, and encrypted data in the Plugins API**

These terms apply to the Plugins API, which is available to Claude Enterprise organizations only. Claude Console organizations and organizations with HIPAA readiness enabled cannot use it.

**Enterprise Admin API key.** The credential that Plugins API calls require. It carries scopes, such as `read:plugins` and `write:plugins`, and the organization's primary owner creates it.

**Customer-managed encryption key.** A separate kind of key that some organizations use. It encrypts each plugin version's files and five of the version's fields.

**Encrypted fields.** The five are `display_name`, `description`, `manifest_version`, `release_notes`, and `components`. When the encryption key is unavailable, the API sends `null` for them. All remaining fields arrive with their usual values.

**`cmek_key_disabled` and `cmek_key_network_blocked`.** The pair of `error_code` values that report an unavailable customer-managed encryption key. Each one is delivered with HTTP status `400`.

**Library marketplace.** The marketplace that an organization's first upload creates. Removing one of its plugins with `DELETE /v1/organizations/plugins/{plugin_id}` has a prerequisite: the plugin's skills must be withdrawn from claude.ai, and that step needs the encryption key. During an outage of the key, the delete can therefore answer `400 cmek_key_disabled`, and the plugin remains.

**Installation setting.** A rule for who can use an organization-owned plugin, set for the whole organization or for a single group.

**`rbac_group_` ID.** The identifier of a group in installation settings. The group endpoints of user management supply these IDs.